Getting a design system into the + > Design system menu of every teammate in Claude requires help from an organization owner. If you are not one, you will see two options grayed out in Share, one for the organization-wide audience and one called Default design system. Invite an organization owner through Share, grant them Owner access to the design system, and ask them to widen the audience. They do this by choosing Anyone at [your organization] and confirming the change. The design systems beta runs on Pro, Max, Ultra, Team and Enterprise, and Free accounts don't have it.